`BetaLocalFilePolicy`, the file policy shipped for the Anthropic Python SDK's browser toolset (`browser_toolset_20260801`), checks an upload path once, before the driver opens the file. For that reason nothing the model can reach should be able to write to the directories listed in `upload_roots`. With `upload_roots=["/task/uploads"]`, for example, no other tool that the model can call should have write access to `/task/uploads`.